**Worked example: an empty ticket queue and a Gmail search**

Suppose the owner of a repair shop uses the review-reputation skill from Anthropic's Small Business plugin (GitHub repository anthropics/knowledge-work-plugins) to find out what customers are complaining about. The owner has connected Gmail and a newly created HubSpot account. The skill's gotchas file, its list of mistakes to avoid, governs two decisions in this run.

**Decision one: HubSpot authenticates and returns nothing.** The file lists this response as the wrong one:

> ⚠️ HubSpot returned 0 tickets. Check your connection or permissions.

New accounts and test portals can legitimately hold no tickets, so the empty result is not evidence of a fault. The skill directs Claude to add one line to the Sources section of the report and continue:

```
HubSpot tickets: 0
```

Had authentication failed, flagging a connector issue would be correct. That is the only condition under which the skill calls for such a flag here.

**Decision two: which terms go into the Gmail search.** Searching only for `refund cancel unhappy` is the mistake that the file names. The skill tells Claude to use the full seed list, meaning the starting search terms stored in `sources.md`, which includes phrasings like "took forever" and "never again." If one of the shop's customers wrote that a parts order "took forever," the full list would match that message.

The wider search could also return email unrelated to any complaint. The skill tolerates this and has theme extraction, the grouping of feedback into topics, filter the noise, because it judges including too much to be cheaper than missing a theme.